**Making room on a tag key's list**

Only so many values can be active on one tag key's list in project tags (beta). Once the list is at that limit, the Claude Admin API responds with a `400` error, and the way forward runs through an owner, who can archive values in claude.ai to free up space. The error code that signals a full list is `too_many_listed_tag_values`.